Sometimes a task handed to a Claude Code subagent turns out to contain several pieces that can run side by side, as when a reviewer wants one verifier per finding. The subagent can pass those pieces down itself, because Claude Code permits delegation chains that reach three layers beneath the main conversation in its default configuration. The workers spawned this way, by a subagent and not by the main conversation, are called nested subagents.